**Q: I'm moving my Zoom Video SDK app from WinForms to WPF. I assume the frame handler still checks `InvokeRequired` before touching the image control?**

No, the WPF version goes through the `Dispatcher`. In the UI Integration Guide for Zoom Video SDK Windows, from the partner-built Zoom plugin in Anthropic's knowledge-work-plugins repository, a WPF consumer of the C++/CLI wrapper's `VideoFrameReceived` event calls `Dispatcher.CheckAccess()`. If that returns false, the handler queues the update with `Dispatcher.BeginInvoke`. Otherwise it sets `image.Source = e.Frame` directly. Note the negation in the condition, which the WinForms `InvokeRequired` check does not have:

```csharp
wrapper.VideoFrameReceived += (sender, e) => {
    if (!Dispatcher.CheckAccess()) {
        Dispatcher.BeginInvoke(new Action(() => image.Source = e.Frame));
    } else {
        image.Source = e.Frame;
    }
};
```